**Q: Pods won't start, or the service can't be reached. What does plugin-dev's example Kubernetes skill say to check?**

The Kubernetes Operations skill in the plugin-dev plugin's advanced plugin example (`anthropics/claude-plugins-official`) gives a check, a symptom and a fix for each problem.

When pods aren't starting, run `kubectl describe pod <name>` and look for image pull errors or resource constraints. The fix is to verify the image name or increase resources.

When a service isn't reachable, run `kubectl get svc` and `kubectl get endpoints`, and look for missing endpoints or a wrong selector. The fix is to verify that the pod labels match the service selector.